An incident responder is handed a flagged item late in the afternoon. He needs to see what else has been flagged, pull up this one in particular, and then record a change to it. His organization keeps this information in eSentire Atlas.

Investigating findings is the first purpose stated for atlasFindings, a plugin on the Claude marketplace that works across a user's eSentire Atlas environment. Three of its tools carry "finding" in the name: `list_findings`, `get_finding` and `update_finding`. As their names suggest, they line up with the responder's three steps of listing, retrieving and updating. The plugin also includes a tool called `get_signal_data`, whose name refers to signal data. These four tools are part of the 19 that atlasFindings provides, and the plugin is found at claude.com/marketplace/plugins/atlasfindings.